A historical society has two services: a newsletter writer on Claude Opus 4.7 and a transcript compiler on Claude Opus 4.6. Its one developer has a weekend to improve them within the Opus 4 series.

All three Opus 4 models in play have a 1M context window. Claude Opus 4.8 is the most capable of the series, with clearer, warmer writing, and its 1M context comes at standard API pricing with no long-context premium. That suits the newsletter. Going from Opus 4.7 takes a model-ID swap to `claude-opus-4-8` plus prompt re-tuning, with no new breaking changes.

The compiler can stay on the older Claude Opus 4.6. That model supports adaptive thinking, which is recommended, and 128K max output tokens. Large outputs require streaming, so the long compilations must be sent as streaming requests.